During a flash sale, an online shop fires hundreds of asynchronous Claude requests to tag products. Each reply triggers a slow database write in a `thenApply` callback. Under that load, the code that submits requests starts to stall, though it was written never to wait.

The cause is a limit in the Anthropic Java SDK. The client's completion executor, which starts async requests, processes responses and runs chained callbacks, has at most 64 threads by default. Once all 64 are busy, as happens when callbacks block, new work runs on the thread that submits it. That can be the thread that made the call, or one of the HTTP client's threads, and either can end up blocked.

For blocking callbacks, the shop should pass its own executor through the `completionExecutor` builder method, which is available in the latest version of the Java SDK.